**I clicked Refresh on a cloud account that we linked a while ago and got “Couldn’t verify access”. Has it been unlinked?**

It hasn't. The account keeps its link while you sort this out. On a refresh in Anthropic's Verification Portal, that message points to a problem with the access granted for verification, and there are three possible explanations. Someone may have removed the access, it may have been configured in a way that the portal doesn't accept anymore, or it may never have been set up.

Whichever applies, the remedy is to grant the access again. You begin that from **Link account** on the **Linked accounts** page, entering the same account.